When an amendment gives no reason for its existence in the recitals and none is clear from context, the purpose line is to be left out of the report and not filled with a guess. Where a reason is available, it takes one sentence. The rest of the entry lists material changes with section references: a plain-English before-and-after for an altered provision, what a new provision does, and what a deletion removed and why it matters. Claude receives these instructions for Mode 1, the all-changes summary, of the amendment-history skill in Anthropic's claude-for-legal commercial-legal plugin.